The Pitch plugin, a presentation tool listed in the Claude marketplace, builds on-brand decks directly from Claude, according to its listing. A deck here means a slide presentation. The listing adds that Pitch pulls from the context the user has already connected, so the material for a deck can come from what the user has linked to Claude beforehand.